Production API traffic in a Claude Console organization can be blocked by whoever is able to replace the IP allowlist through the Admin API (beta): the holder can shut out all systems that the allowlist covers and leave only its own connected. The opposite abuse is also possible, which is opening the list to the whole IPv4 address space. In Claude Enterprise, this power belongs to an Enterprise Admin API key with the `write:ip_allowlist` scope, and such a key does not stop working when its creator leaves or moves to a different role.